The lifetime of an Enterprise Admin API key is open-ended: the key has no expiration date. This is the credential that the Admin API and the Compliance API take in a Claude Enterprise organization. Retiring one is a manual job. Create a replacement, move your program to it, confirm that its calls succeed, and then delete the old key on the API settings page in claude.ai, listed as **API** under **Organization settings**.